A developer at a hotel chain is ordering a virtual machine that will link claude.ai to the chain's room-inventory MCP server. The provisioning form asks which operating system, packages and permissions to include, and she wants to get it right in one request.

For an MCP tunnel in Claude Enterprise deployed with Docker Compose, the deployment has four requirements:

* A Linux host or VM with Docker Compose 2.24 or later
* A user with access to Docker and `sudo`
* cosign 3 or later
* OpenSSL 3

The version numbers matter, so a VM image that ships a Docker Compose release older than 2.24 needs updating first. She uses cosign to check the signatures and provenance of the tunnel release before each install or upgrade.